**An hour in, the whole version list for two of my plugins still says `scan_unavailable`. One is brand new, the other has passed scans before. Same treatment?**

They are treated alike until your limit, and differently after it. While every scanned version of a plugin reads `scan_unavailable` in the Plugins API, results might still be unavailable, so do not upload. Keep rechecking every few minutes up to a limit that you choose, such as 1 hour.

At the limit, look at each plugin's history. If no version of the new plugin has ever had a `pass` or `warn` scan, get a new scan for it then. The plugin with earlier passing scans falls under the other case: try again later.